**I want Claude to work in just one Slack channel that has guests, not all of them. Where's the setting, and how do I keep it narrow?**

The Claude Tag setting is **How should Claude work in channels with guests**. To reach it:

1. Go to `claude.ai/admin-settings/claude-tag`.
2. Open the **Channels** tab under **Claude's access**.
3. Select the channel, its workspace, or **Slack**.
4. Open that page's **Advanced** tab.

What you select in step 3 is the scope, and the value applies to every guest channel that scope covers. For a single channel, set it on that channel's own page. Both **Channel only** and **Full access** restore replies, but only an organization Owner can choose **Full access**.